# Briefing: the nine callbacks of IMeetingServiceEvent

`IMeetingServiceEvent` is a C++ interface of the Zoom Meeting SDK for Windows, declared in `SDK/x64/h/meeting_service_interface.h`. According to the Windows Meeting SDK guide in the Zoom plugin for Claude, a class deriving from it must implement 9 methods. Eight are cross-platform, and the last is Windows-only yet mandatory on Windows.

```cpp
class MeetingServiceEventListener : public IMeetingServiceEvent {
public:
    void onMeetingStatusChanged(MeetingStatus status, int iResult) override;
    void onMeetingStatisticsWarningNotification(StatisticsWarningType type) override;
    void onMeetingParameterNotification(const MeetingParameter* meeting_param) override;
    void onSuspendParticipantsActivities() override;
    void onAICompanionActiveChangeNotice(bool bActive) override;
    void onMeetingTopicChanged(const zchar_t* sTopic) override;
    void onMeetingFullToWatchLiveStream(const zchar_t* sLiveStreamUrl) override;
    void onUserNetworkStatusChanged(MeetingComponentType type, ConnectionQuality level, unsigned int userId, bool uplink) override;
#if defined(WIN32)
    void onAppSignalPanelUpdated(IMeetingAppSignalHandler* pHandler) override;
#endif
};
```

**Status.** `onMeetingStatusChanged` fires on transitions such as joined, ended and failed. Most apps, the guide notes, are interested in this method alone.

**Setup.** `onMeetingParameterNotification` hands over the meeting parameters right before the meeting starts.

**Warnings and connection quality.** `onMeetingStatisticsWarningNotification` carries statistics warnings, network issues among them. `onUserNetworkStatusChanged` signals that a user's network quality has changed.

**Other meeting events.** `onSuspendParticipantsActivities` is called when the activities of participants are suspended. `onAICompanionActiveChangeNotice` follows a change in AI Companion status, and `onMeetingTopicChanged` follows a change of meeting topic. When the meeting is at capacity, `onMeetingFullToWatchLiveStream` supplies a livestream URL.

**Windows only.** `onAppSignalPanelUpdated` fires upon an update to the app signal panel. Its place inside an `#if defined(WIN32)` block does not make it optional: Windows builds must implement it.